**What is a `wapl_` ID?**

*Found an ID starting with `wapl_` in our Claude Compliance API activity export and I have no idea what it refers to.*

It identifies a request to review a usage policy warning. When a member sends Anthropic such a request, `GET /v1/compliance/activities` records an activity of type `org_warning_appeal_submitted`. Its `warning_appeal_id` field is a string containing the tagged ID of the request, for example "wapl_01HX...". To find all of these requests, filter the feed with `org_warning_appeal_submitted` in `activity_types[]`. Like other activities, each one has an `actor` along with optional `id`, `created_at`, `organization_id` and `organization_uuid` fields.